**A dataset stops partway through its rows**

An application asks Claude Fable 5.1 at `xhigh` effort for a large dataset, and the output ends abruptly even though the limit seemed generous for the data. The thinking that preceded the reply drew on the same allowance as the rows themselves. That allowance is `max_tokens`, a single limit covering reasoning, drafting and the reply. For long deliverables at `xhigh` or `max` effort, set it to fit the thinking as well as the final text.